The inventory program at Ingrid's museum is slow, and its yearly report can take about eight minutes to appear. As the developer automating the desktop, she asks how long a single pause may last and in what unit it is given.

In the Claude API beta Messages reference, pauses belong to the computer toolset's `wait` tool, which waits for a specified duration. Its input type, `BetaComputerWaitInput`, has one field: `duration`, a number measured in seconds, with a maximum of 300.

A two-minute pause is written as:

```json
{ "duration": 120 }
```

Because 300 seconds equals five minutes, Ingrid's eight-minute report cannot be covered by one `wait` call. A value of 480 exceeds the maximum. She also notes that the unit is seconds, so her handler must not read 120 as milliseconds.